List Bundle Domains, the beta Claude API endpoint that lists the hosts a Claude Tag Bundle allows or blocks, paginates with an opaque cursor. Each response carries a `next_page` value. Passing that value as the optional `page` query parameter fetches the following page:

```
GET /v1/organizations/claude_tag/bundles/{bundle_id}/domains?page={next_page}
```

On the last page, `next_page` is null.